**We've always filed our month-end close steps and our accounting team's training under operations. Where does the finance plugin's audit-support skill put them?**

Anthropic's audit-support skill, part of the finance plugin in the knowledge-work-plugins repository, lists both as examples of entity-level controls, its term for broad controls that operate across the organization and affect multiple processes. Training comes under financial reporting competence, which the skill breaks down as staffing, training and qualifications. Close steps come under the period-end financial reporting process, which covers close procedures and GAAP compliance reviews. In the skill's SOX 404 framework, then, whether the finance team is adequately staffed and qualified, and how the books are closed at period end, are both counted as organization-level controls.